**Side by side: an orchestration mode switched on and switched off (Claude API, Python)**

Anthropic's Python example for `claude-opus-5-6` defines a session-level orchestration mode around a tool called Workflow, which runs subtasks as parallel subagents. Comparing the two states shows how little changes in the request itself.

| | Mode on | Mode off |
|---|---|---|
| Orchestration tool | Workflow | The same Workflow tool |
| Permission to use it | Standing, with no need to ask first | Opt-in, request by request |
| Announcement | `MODE_ENTER` | `MODE_EXIT`, sent once |
| Top-level system prompt | Generic | Identical |

In both columns the system prompt says nothing about orchestration:

```python
SYSTEM_PROMPT = (
    "You are a helpful general-purpose agent. Answer the user's request directly."
)
MODE_EXIT = (
    "Orchestration mode is off. The Workflow tool's standard opt-in rule applies again."
)
```

The model learns which state applies only from mid-conversation system messages, which are system messages placed during the conversation and which require a model and platform that support them.

While the mode is on, `claude-opus-5-6` is instructed to scout a substantive task itself and then delegate to parallel subagents by default. `MODE_ENTER` ranks the most exhaustive, correct answer above the fastest one. It also sets two restraints: a workflow should match the way the problem naturally decomposes, not the largest size that the tool permits, and conversational or trivial turns are worked solo.

The left column is the expensive one. One request can open many subagent conversations and multiply token usage, so the mode belongs on work that justifies the cost.